**I assumed Claude Sonnet 5.5 was the replacement for Opus 5.5. Is that right?**

That isn't how Anthropic frames it. In the description of its on-demand webinar "Building with the Claude 5.5 Family," Anthropic says that Claude Sonnet 5.5 "joins Opus 5.5 on the Claude Platform as a faster, lower-cost complement." The two models sit alongside each other on the Claude Platform, and Sonnet 5.5 is the one that Anthropic presents as quicker and cheaper. The webinar treats them as a pair: it covers which tasks to run on each model, and it includes an arrangement in which Opus 5.5 plans the work and Sonnet 5.5 executes it.